To switch between staging and production, the developer of an astronomy-club stargazing planner wrote a small loader that reads a YAML file and hands the Claude client two values: which workspace to use and which AWS region it lives in. The loader keeps drifting out of date.

The SDK clients for Claude Platform on AWS make that loader unnecessary, because they read both values from environment variables automatically:

```bash
# Replace these values with your workspace ID and its AWS region
export ANTHROPIC_AWS_WORKSPACE_ID='wrkspc_01AbCdEf23GhIj'
export AWS_REGION='us-west-2'
```

`ANTHROPIC_AWS_WORKSPACE_ID` carries the workspace ID, and `AWS_REGION` carries the region. A Claude Platform on AWS workspace is bound to a single AWS region, so the region exported should be the one that belongs to that workspace. Each deployment of the planner sets its own pair of variables, and the application code stays identical across staging and production.